Model-derived gold is a bias risk that `/claude-api build-eval` flags when reusing an eval for a Claude app. "Gold" means the expected outputs, and reference-match scoring grades an output by its agreement with them. If the gold came from a model under comparison, especially the incumbent in a model migration, the score rewards imitating that model. The workflow states the problem openly and prefers a rubric or a pairwise judge, or has a sample of the gold human-verified first.